**Q: Does it matter how I open the prompt when I'm working from a real avatar photo in QuickDesign? I usually start with "Compose a frame".**

According to the QuickDesign skill, it does. The last item on its pre-generation checklist has Claude check that the prompt is edit-style rather than compose-style:

```
Edit-style:    Edit @Image1: ...
Compose-style: Compose a frame...
```

Here `@Image1` is the label for the first attached reference image. The skill's stated reason is that compose-style wording triggers regeneration and loses the avatar's authenticity. Its multi-reference guide adds that even with several references attached, a prompt opening with "Compose a vertical 9:16 frame..." makes nano-banana-2 regenerate a fresh AI-look image instead of editing the avatar. For UGC work it recommends edit-style verbs such as `Edit @Image1: add ...`.